Owen reviews third-party add-ons before his team installs them. He has cloned anthropics/knowledge-work-plugins, opened `partner-built/zoom-plugin`, and wants to know what each file is for so that he reads the right ones first.

The Zoom Plugin's layout has five parts:

- `.claude-plugin/plugin.json` is the Claude plugin manifest.
- `.mcp.json` is the bundled Zoom MCP server definition.
- `skills/` holds all plugin skills and their supporting references.
- `README.md` is the user-facing overview.
- `CONNECTORS.md` contains notes on the bundled MCP connectors.

To see which servers ship with the Zoom Plugin, Owen reads `.mcp.json` together with `CONNECTORS.md`. For the workflows and the Zoom reference material, he goes to `skills/`. The overview in `README.md` is the part written for people who will use the plugin.